A backend engineer inherited a Python prototype that answers questions over annual reports. When a figure looks odd, she cannot tell which report was consulted or what it returned, and she has started scattering print statements around the code.

The Claude Cookbook's LlamaIndex ReAct agent tutorial (March 2, 2024), which sets Claude Opus 5.5 as its LLM, creates the agent with `verbose=True`. Here `query_engine_tools` is the list of tools that wrap the retrieval engines:

```python
agent = ReActAgent.from_tools(
    query_engine_tools,
    llm=llm,
    verbose=True,
)
```

Each query then prints a trace. Thought is the agent's reasoning, Action is the tool name (such as `lyft_10k`), Action Input is what the tool was sent, and Observation is what came back. The trace closes with a final Thought and an Answer. Comparing the Observation lines with the Answer lets her see whether the odd figure came from a tool.